**Q: Our Claude Desktop fleet has `coworkTabEnabled` false, no `chatTabEnabled`, Code on, and `desktopHome` never set. What does it default to?**

That depends on the version and the date. Claude Desktop v5.1231.0 (2026-11-10) changed how an unset `desktopHome` reads where `coworkTabEnabled` is `false`, `chatTabEnabled` is not `true` and Code is on:

- At launches after 12:00 PM PT on November 10, 2026, it reads as `off`, so people keep only Code.
- From 12:00 PM PT on December 17, 2026, it reads as `standard` there too.
- Versions 4.4212.0 to 4.23118.1 read it as `standard` there at launches after 12:00 PM PT on November 10.

A key explicitly set to `off` stays `off`. If a configuration server sends your settings, set the key there too.